To learn about one person, a user of the Common Room plugin for Claude supplies an email address or a name together with a company. Claude responds with identity details, CRM fields, scores, website visits, activity history, analyses from Spark and conversation starters. Someone missing from Common Room is searched for by name and company in Prospector instead. The skill behind this lookup is `contact-research`.